A US company sells an inventory assistant, built on the Claude API, to shops abroad. Its developer hardcoded the company's home country into every customer registration sent to Anthropic. She also left out her internal account numbers, because some are shared between records and she feared a conflict.

Both choices misread fields in `external_user_details` on a user profile, the record that attributes traffic to one end customer. The `country` field describes the end customer, so it should hold the shop's country. The `reference_id` field takes her own stable identifier for the shop, and uniqueness isn't required.

For a shop that really is in the United States, the Python SDK call is:

```python
client = anthropic.Anthropic()

profile = client.user_profiles.create(
    external_user_details={"reference_id": "cust-8f2a1c", "country": "US"},
)
```

For shops elsewhere, she fills `country` from each customer record.